**Q: I'm building a contract grid with the tabular-review skill in the claude-for-legal corporate-legal plugin. If Claude runs across something worrying, like a poison pill, does it just fill in the cell and keep quiet, since the job is only extraction?**

No. The `tabular-review` skill tells Claude what to do when an extraction reveals an issue: note the issue, and suggest running the `diligence-issue-extraction` skill on that document. It gives two examples, a MAC clause that references a specific earnings target and a poison pill. The instruction is to suggest the follow-up, and it concerns the particular document where the issue appeared. The two skills divide the work, with `tabular-review` extracting data points into a table and `diligence-issue-extraction` finding issues.